**Q: I thought `$.state` survived module reloads, but after I edit my Claude Code mod the counter jumps back to an older number. What's overwriting it?**

Probably your own loader. The `session.start` hook runs before the first prompt and fires again on every module reload. If it copies a value from `$.store`, the persistent key-value store, into `$.state`, each reload replaces the live value with the stored one. When the store lags behind, you see the older number. Save on every change so the two stay in step. With `count` as an atom and `update` imported from `claude-code`:

```javascript
onPress: async () => {
  const saved = Number((await $.store.get('count')) ?? 0)
  await $.store.set('count', saved + 1)
  await update($, count, () => saved + 1)
}
```